The workflows of the Long-Horizon Coding Agent Demo (archived repository anthropics/riv2025-long-horizon-coding-agent-demo) need three GitHub labels to exist. `agent-building` means the agent is actively working on the issue, `agent-complete` means it has completed the issue, and `tests-failed` means tests failed during the agent build. The README creates them with `gh api`:

```bash
gh api repos/OWNER/REPO/labels -f name="agent-building" -f color="FBCA04" -f description="Agent is actively working on this issue"
gh api repos/OWNER/REPO/labels -f name="agent-complete" -f color="0E8A16" -f description="Agent has completed this issue"
gh api repos/OWNER/REPO/labels -f name="tests-failed" -f color="D93F0B" -f description="Tests failed during agent build"
```